**Q: We have a negotiated discount with Anthropic. The budget I see on a deployment through `anthropic_beta_deployment` is measured at our discounted rate, isn't it?**

A: It isn't. In the Anthropic Terraform provider's `anthropic_beta_deployment` data source, `budget.limit.max_list_cost` is the maximum list cost a session may accrue. List price is used regardless of any negotiated discount, so the cap fires at or before the actual charge. The read-only `budget` attribute that holds this limit is a spend ceiling stamped onto each session created from the Claude Managed Agents deployment, and it is absent when no budget is set. The cap's `amount` is in minor units of the currency, which are cents for USD, so "500" is $5.